An internal tools developer at a hotel chain is building two things: a dashboard showing which tool sets exist for Claude in Slack, and an onboarding job that grants them to new properties' channels. She needs to know what key to request from her administrator.

Those tool sets are Claude Tag Bundles, named sets of access managed through the Claude Tag API (beta, Claude Enterprise organizations only). Calls need an Enterprise Admin API key, placed in the `ANTHROPIC_API_KEY` environment variable, with scopes that match the work:

* `read:claude_tag` to read, which covers the dashboard's listing of Bundles
* `write:claude_tag` to make changes, such as attaching a Bundle to a channel

With the key in `ANTHROPIC_API_KEY`, Python code creates the client without arguments:

```python
client = anthropic.Anthropic()

bundles = client.beta.organization.claude_tag.bundles.list()
```